**Skill and plugin security scanning during review**

Skill and plugin security scanning is a feature of Claude Enterprise plans. With it enabled, every version of a skill or plugin that is submitted to the organization library is checked automatically for malicious content. A failed scan blocks approval: the reviewer can't approve that submission until the author fixes the problem and submits the item again.